Dmitri, who automates chores for a catering business, has a loose TypeScript function for following up with event clients. He wants it to become a clickable button in the chat of the Claude Agent SDK email-agent demo.

The function needs to become an action template, the file behind a one-click Action. Each template file exports two things: `config`, which holds metadata and the parameter schema, and `handler`, an async function that executes the action.

```typescript
import type { ActionTemplate, ActionContext, ActionResult } from "../types";

export const config: ActionTemplate = {
  id: "follow_up_event_client",
  name: "Follow up with event client",
  description: "Follows up after a catered event",
  parameterSchema: {
    type: "object",
    properties: {
      recipient: { type: "string", description: "Email recipient" }
    },
    required: ["recipient"]
  }
};

export async function handler(
  params: Record<string, any>,
  context: ActionContext
): Promise<ActionResult> {
  // follow-up logic goes here
  return { success: true, message: "Action completed successfully" };
}
```

His existing logic moves into `handler`, which receives the parameters and an `ActionContext`.